**`tool_choice: any` worked yesterday; today it's a 400**

*All I changed was enabling extended thinking with a `budget_tokens` value on my Claude API extraction job. The error reads `Thinking may not be enabled when tool_choice forces tool use.` Would naming one specific tool get around it?*

No, naming a tool triggers the same error. Both `any` and a named tool count as forced tool use, and extended thinking can't be enabled alongside either of them. The Claude API rejects the combination with a 400 `invalid_request_error`.

To keep extended thinking on, change `tool_choice` to `auto` or `none`, the two settings that don't force a tool call. For your extraction job, that means giving up the forced call whenever the request carries an extended thinking budget.